**We're a Java shop. Where's `EnvironmentWorker` in the Java SDK?**

It isn't there. For self-hosted Claude Managed Agents environments, where tools run on your infrastructure, the worker helpers are `EnvironmentWorker` and the poller, and only the Python, TypeScript and Go SDKs include them. Java, Ruby, PHP, C# and Rust have neither. Run the worker with one of the three supported SDKs, or use the `ant` CLI:

```
ant beta:worker poll
```

Choose an SDK worker if sessions need memory stores, because the CLI worker doesn't mount them. One platform is an exception to all of this: Claude Models on Google Cloud (Anthropic managed) supports none of these pre-built workers, so there you write your own against the Environments Work endpoints.